An operations lead at a materials startup wants a few weeks to finish reviewing settings before scientists start bringing old projects into the company's Claude account. She considered asking everyone by email to hold off, but she would prefer an actual switch that she can reverse.

The switch is **Allow members to add previous Claude Science app work**. With it off, members can't add work from the standalone Claude Science app to the organization. Their projects stay where they are, and members can add them later if she turns the setting on. In the meantime she should ask members to keep their own copies of what they need.

Waiting has a hard limit for one group: organizations with HIPAA compliance enabled can't add work after March 31, 2027. The setting also doesn't stop members from adding the work to another organization or account they use.